**Naming convention for tool schemas in Python?**

My file of Claude API tools is growing, and I've got variables called `schema1` and `weather_def`. I keep losing track of which schema belongs to which function.

**Answer:** Name each schema variable after its function and add a `_schema` suffix. A function called `get_current_datetime` gets a schema called `get_current_datetime_schema`:

```python
def get_current_datetime(date_format="%Y-%m-%d %H:%M:%S"):
    ...

get_current_datetime_schema = {
    "name": "get_current_datetime",
    # ... rest of schema
}
```

In general terms, the pattern is `function_name` followed by `function_name_schema`. It keeps your schemas organized and makes each one easy to match with its function.